A wedding-planning assistant runs on the Claude API. Its developer posts a chat message reading "opened just now" whenever a record arrives showing that someone at Anthropic viewed a conversation. One message appears on Wednesday for a view that took place on Monday.

That gap is expected. Access Transparency, available to eligible customers, writes an `anthropic_access` event for each human view by Anthropic personnel and a `cmek_preserve` event when content is preserved. Anthropic delivers both to the Compliance API Activity Feed within 2 business days of the access or preservation. The feed should not be treated as a real-time alerting channel.

The fix is to drop "just now" and print the event's `accessed_at` value, which says when the access occurred. That time can precede the event's appearance in the feed by up to 2 business days.